Local session transcript content, for Claude Enterprise organizations, is captured only while Anthropic's Compliance API is turned on. Once the **Compliance API** toggle goes off, that content stops being captured. Turning the toggle on again resumes capture from that point, not from the moment it stopped, and the transcripts that went uncaptured in between can't be recovered later.